**If I tell Claude in Slack "every weekday at 9am", it'll just use my local time, right?**

Don't assume that. Schedules for Claude Tag routines (jobs that Claude runs on a schedule) run in UTC, so you should name the timezone in every message that sets one up. Write the zone directly after the time, as in "every weekday at 9am Pacific" or "every Friday at 3pm Eastern". A full message looks like this:

```text
@Claude every Friday at 3pm Eastern, post a digest of this week in this channel: what got decided, what's still open, and anything waiting on someone.
```

If an existing routine is posting at the wrong hour, name it and give Claude the new time with a zone, such as "move the standup summary to 10am Pacific".